**Q: A coworker told me SetPixel is far too slow for building bitmaps from Zoom video frames and that I should use LockBits. Is that right? And while I'm asking, how do I handle threads in the .NET UI?**

Your coworker's advice agrees with the `video-sdk/windows` skill in the partner-built Zoom plugin for Claude, which says `LockBits` is 100x faster than SetPixel for image manipulation. On threading, the skill's answer depends on the UI framework: thread marshaling uses InvokeRequired in WinForms and the Dispatcher in WPF. Both points are among the skill's C++/CLI patterns for wrapping a native library, such as the Zoom Video SDK for Windows, for .NET.